Hana runs the outbound proxy at a media company. It forwards only the request headers on an approved list, and a development team has asked her to let through their lookups of individual agent threads. She needs to know which Anthropic-specific headers might appear.

The team uses Get Session Thread (`GET /v1/sessions/{session_id}/threads/{thread_id}`), a beta Claude API endpoint for Managed Agents. It accepts three headers, each of them optional:

- `anthropic-version`, a string
- `anthropic-beta`, an array of AnthropicBeta values
- `anthropic-workspace-id`, a string

Hana adds all three names to her list. A typical call to the Claude API sends `anthropic-version: 2026-10-21` and `anthropic-beta: managed-agents-2026-04-01`, and the example call for Claude Platform on AWS also sends `anthropic-workspace-id`. Authentication travels separately, such as `Authorization: Bearer $ANTHROPIC_API_KEY` on the Claude API.